**The app won't start in the new checkout**

Whenever Mei starts a Claude Code session in a worktree (a fresh, separate checkout of her repository), her analytics dashboard crashes on launch because its environment file is missing. She has been copying it over by hand each time.

A worktree doesn't contain gitignored files like `.env`. Claude Code's fix is a `.worktreeinclude` file at the repo root, written in the same syntax as `.gitignore`. Mei lists the gitignored files she needs:

```text
.env
.env.local
config/dev-credentials.json
```

Claude Code then copies those files into every worktree it creates. The list should stay limited to small files. Adding `node_modules` would mean a full copy per worktree, so for dependencies Mei keeps the install command in `CLAUDE.md` for Claude to run in the new checkout.